The `rmcp` SDK crate alone does not complete the MCP (Model Context Protocol) weather server in Rust, which also calls the National Weather Service API and deserializes its responses. Five further dependencies accompany the SDK, in a package that uses Rust edition 2024. Three of them enable a feature: `full` on `tokio`, `json` on `reqwest` and `derive` on `serde`. These are the lines to add in `Cargo.toml`:

```toml
tokio = { version = "1.53", features = ["full"] }
reqwest = { version = "0.13", features = ["json"] }
serde = { version = "1.0", features = ["derive"] }
serde_json = "1.0"
anyhow = "1.0"
```